**Q: My agent definition is done (model, system prompt, tools), but there's nowhere obvious on it to say "work on this GitHub project." Where does the code come from in Claude Managed Agents with Java?**

It comes from the session. A GitHub repository is mounted as a session resource, meaning something attached to one particular session. In the Anthropic Java SDK, where Managed Agents sits under the `client.beta()` namespace, you declare the repository inside `SessionCreateParams`, and it is mounted when `client.beta().sessions().create(...)` creates the session. The agent and environment must already exist and are referenced by ID.

```java
var session = client.beta().sessions().create(SessionCreateParams.builder()
    .agent(agent.id())
    .environmentId(environment.id())
    .asyncTools(BetaManagedAgentsSessionAsyncToolsEnabledParams.builder().build())
    .addVaultId(vault.id())
    .addResource(BetaManagedAgentsGitHubRepositoryResourceParams.builder()
        .url("https://github.com/org/repo")
        .mountPath("/workspace/repo")
        .authorizationToken("ghp_your_github_token")
        .build())
    .build());
```

The vault passed to `.addVaultId(...)` holds the GitHub MCP credential.